**Q: I'm new to this. What do organizations actually have coding agents do?**

Anthropic's 2026 State of AI Agents Report lists five uses of AI coding agents, with the share of organizations that reported each one. The most common, at 42%, was leading development with humans in the loop to review code and set strategy. Next came building complete features with limited human review, at 40%. Two uses tied at 35%: guiding critical architecture decisions, and writing boilerplate code and suggesting code snippets. The least common of the five, at 32%, was writing small code snippets and getting code suggestions.